The healthcare reference in the Zoom plugin, a partner-built Claude plugin in Anthropic's knowledge-work-plugins repository, includes a caution about scopes for the Zoom Healthcare API. It says that scope names are defined per operation and that they frequently use granular scope names. Its instruction is direct: "Check the API Hub operation page for the exact scopes before implementation." The file's endpoint table lists methods, paths, summaries and operation IDs, with no scope column.